**WebFetch and claude.ai artifact links in Claude Code 2.1.286**

WebFetch, Claude Code's tool for fetching URLs, was aligned with the Artifact tool for claude.ai artifact links in version 2.1.286 (September 30, 2026). It began asking the same questions as the Artifact tool's read. While the session's network access was on, no artifact prompt appeared; while it was off, there was one prompt per artifact. A yes given by auto mode also stopped counting where only the user can answer.